Hana, a business analyst who is new to the command line, inherited a shell snippet that fetches daily numbers about what her organization builds with Claude. She is unsure how the day she wants actually reaches the server, because the URL in the snippet contains no date.

The snippet calls Get Artifact Activity, a Claude API endpoint that reports artifact creation for one UTC day. It is a GET request to `/v1/organizations/analytics/artifacts`, and `date` is a query parameter. Two curl options work together to deliver it, `-G` and `-d 'date=2026-09-01'`:

```bash
curl -G https://api.anthropic.com/v1/organizations/analytics/artifacts \
    -H 'anthropic-version: 2026-10-21' \
    -H "Authorization: Bearer $ANTHROPIC_API_KEY" \
    -d 'date=2026-09-01'
```

To report on another day, Hana keeps `-G` and edits the value after `date=`, using YYYY-MM-DD and nothing earlier than 2026-01-01. Her key needs the `read:analytics` scope.